**I came across a Langfuse plugin in the Claude plugin marketplace. What is it, and what is Langfuse in the first place?**

Langfuse is an open-source LLM engineering platform, meaning a platform for building and operating applications that use large language models. It covers three areas: tracing, prompt management and evaluation. The Langfuse plugin, listed in the Claude plugin marketplace on claude.com, supplies skills for working with that platform directly from Claude Code. Its listing sums it up as "Skills for working with Langfuse, the open-source LLM engineering platform for tracing, prompt management, and evaluation." With the plugin installed, a developer can integrate with Langfuse from Claude Code and ask Claude to handle Langfuse tasks there.